# Case study: a report between two batches of work

A team uses one long Claude Managed Agents (beta) session to process batches of bug tickets. The primary agent delegates tickets to subagents, each in its own session thread, and sometimes starts a workflow run, in which the server executes a program that the primary agent wrote. Between batches, the team's Python client writes a report and makes room for new subagents.

**The history section.** The report covers what already happened, so a live stream is the wrong tool: thread streams do not replay earlier events. The list call returns a thread's complete history.

```python
for thread in client.beta.sessions.threads.list(session.id):
    for event in client.beta.sessions.threads.events.list(
        thread.id,
        session_id=session.id,
    ):
        print(f"[{event.type}] {event.processed_at}")
```

**The results column.** The first draft had a column for what each workflow run thread returned to its workflow. The team removed it, because no event records that result. The column now shows "done", filled in when the thread's `session.thread_status_terminated` event appears on the primary thread's stream, the session-level stream at `/v1/sessions/{session_id}/events/stream`.

**Making room.** After the first batch, 22 subagent threads sit idle, and the next batch needs 10 new ones. The cap is 25 child threads at a time, and idle threads count, so at least 7 must be archived. For each subagent thread that has finished its work, the client calls:

```python
archived = client.beta.sessions.threads.archive(thread.id, session_id=session.id)
print(archived.status, archived.archived_at)
```

The call works only when the thread is `idle`, and it is optional: a smaller batch of 3 would fit without it. Workflow run threads are skipped. They are exempt from the cap, the server archives them, and a client cannot archive them while the run is open.